**My understanding is that Claude Code runs in the browser and is free, same as Claude.ai. Right?**

No, that description fits Claude.ai. In Anthropic's article "Fix software bugs faster with Claude" (October 28, 2025), Claude.ai is the free web interface, while Claude Code is a command line tool with two prerequisites: an npm installation, plus either the Claude API or a Claude subscription. The article also gives it a different role. It says Claude Code is built for autonomous debugging across large codebases, where it carries out investigations that span multiple files and implements the fixes.